**Q: How many seconds is "Moderate" latency for Claude Opus 5.6?**

A: It isn't a number of seconds. Latency labels for Claude models are comparative: they place a model relative to the current lineup. Claude Opus 5.6 and Claude Fable 5.2 are Moderate, Claude Sonnet 5.6 is Fast, and Claude Haiku 5.5 is Fastest.

The time a real request takes depends on three things: how long the prompt is, how long the output is, and the thinking effort, meaning the effort setting that controls thinking depth. Two calls to Claude Opus 5.6 can therefore finish at different speeds while sharing the same Moderate rating.